"Detect changes in Security posture" is Anthropic's guidance on alerting from Security posture activities by the time an integration stored each activity, in place of the activity's `created_at`. It applies once activities from the Compliance API Activity Feed are arriving in a security information and event management (SIEM) system. The two times can differ, because an `org_security_control_attestation_updated` activity can become queryable late, with a `created_at` that already lies in the past.